Automatic recovery of the Inference hooks circuit breaker (Claude Enterprise) depends on settings staying as they were when the breaker tripped. Editing any Inference hooks setting afterward, rotating the signing secret included, ends Anthropic's background checks of the AI security server, and the breaker no longer resets by itself. Turn **Enforce verdicts** back on once the server is fixed. The mechanism covers trips only: enforcement that an administrator switched off with **Enforce verdicts** remains off until it is switched on again.